A Kowalah account, the Kowalah plugin's listing in the Claude marketplace says, holds a marketing team's context, processes and goals in one place. The stated result is that "everyone works from the same playbook." The listing ties this shared setup to having the account, so the account is the condition for it.